The `model` dimension of the Claude API's beta endpoint `GET /v1/organizations/analytics/usage` names the model that produced the usage. The name has the same form that the `models[]` filter accepts, for example `claude-opus-5-5`. The field is null unless `model` is in `group_by[]`. It can also be null on grouped rows whose usage is not attributed to a specific model, such as code execution or some flat fees.